**Our review dashboard should let teammates click any file stored in the Claude Files API and get a copy. Which files will that button work for?**

Only some of them. In the Python SDK, `client.files.download(file_id)` works for files that the code execution tool or skills created. Anything your team put there with `client.files.upload(...)` cannot be downloaded back, even though it has a valid ID and can be referenced in messages.

For the dashboard, offer the download button on generated outputs alone, and serve uploaded originals from your own storage. Uploaded files are still useful on the platform side: you can list them, read their metadata, reference them by `file_id` in Messages API requests, and delete them. The Files API is not available on Amazon Bedrock or Google Vertex AI.